**First stop for a real Python agent project**

After completing Anthropic's Agent SDK workshop (anthropics/agent-sdk-workshop), whose tools all run on mock data, a developer who wants to build a real agent needs somewhere to begin. The first recommendation on the workshop's list is to go to the SDK itself: read its README, then look through the `examples/` directory that comes with it. Both are found in the GitHub repository for the Python Claude Agent SDK, which is named anthropics/claude-agent-sdk-python.